**Alerting on slow scripts from trace data**

*Hey folks, I'm on call for a service built on Claude Managed Agents with async tools. I'd love an alert that fires when one of the agent's scripts runs long. Which OpenTelemetry span should I put the duration threshold on?*

There's no span to attach it to. In a session with async tools on Claude Managed Agents (beta), a script doesn't get an OpenTelemetry span, so the trace never shows a script as a span with its own duration.

The trace does contain turn spans, each covering one period of `running`, and spans for calls that the API runs, as children of the turn span in which they run. A call that has no event has no span. A threshold on those spans measures a call or a period of `running`, not a script.